The documented example for `anthropic_workspace_member`, the Anthropic Terraform provider's resource for Workspace membership, fills its three required arguments in two ways. It sets `workspace_id` through a reference to an `anthropic_workspace` resource, written `anthropic_workspace.example_workspace.id`. The other two are literal strings: `user_id` is a placeholder beginning with `user_`, and `workspace_role` is "workspace_admin".

```terraform
resource "anthropic_workspace_member" "example_workspace_member" {
  workspace_id   = anthropic_workspace.example_workspace.id
  user_id        = "user_01WxYzAbCdEfGhJkMnPqRsTu"
  workspace_role = "workspace_admin"
}
```